**Q: When someone sends Claude a one-on-one message in Slack, do the bundles I configured in Claude Tag come into play?**

That depends on whether the member has connected a Claude account. In Claude Tag, a one-to-one DM from a member who has connected one runs under that member's own claude.ai account. A DM from a member who hasn't connected a Claude account reaches bundles, the access that Owners and Claude Tag admins apply to places in Slack.

Two coworkers in the same workspace can therefore be handled differently when they DM Claude: the connected one works through a personal claude.ai account, and the unconnected one reaches bundles. Group DMs follow a separate rule and get the bundles on the workspace's page and on the **Slack** page.